**Q: I'm writing my first Claude Code hook script. How does it find out what triggered it?**

It reads JSON from stdin. Every Claude Code hook receives a JSON payload there with session information plus data specific to the event. Common fields include `session_id`, `transcript_path`, `cwd`, `permission_mode` and `hook_event_name`. Hooks related to tools additionally get `tool_name` and `tool_input`. With that data your script can decide how to respond. In bash, you can capture the input and extract fields with jq:

```bash
INPUT=$(cat)
EVENT=$(echo "$INPUT" | jq -r '.hook_event_name // "n/a"')
TOOL=$(echo "$INPUT" | jq -r '.tool_name // "n/a"')
```